**Q: I configured an OpenTelemetry exporter in my app, so Claude's server-side spans should flow through it too, right? I'm only seeing client spans.**

Your exporter only carries the Claude SDK's spans, the ones created in your process. The Claude API's spans never travel through your process. Anthropic delivers them straight to your observability backend using a destination.

A destination consists of your backend's OTLP (OpenTelemetry Protocol) HTTPS endpoint plus its auth header. You register it once in the Console, and doing so requires the admin role in your Anthropic organization. Keep the exporter as well, since SDK spans still depend on it. Server-side spans are available on the Claude API only, and both kinds of span were in beta as of October 13, 2026.